**What triggers `user_profile_already_linked` in Claude Platform OAuth? We saw it on a callback, and once at the code exchange after the customer had already approved.**

It signals a conflict with an existing link, and it's the one non-standard redirect error in Claude Platform OAuth (beta). On the redirect, it has two possible causes. Either the customer's Claude organization is linked to your app already under another user profile, or the user profile you named is linked to your app already under another organization.

The token endpoint, `https://auth.claude.com/v1/oauth/token`, can return the same error later in the flow. That happens when the profile or the organization got linked some other way in the gap between the customer's approval and your exchange of the code. Handle it in both places.